A single eval run that lands at or slightly under the baseline's mean score does not show that a cheaper Claude configuration matches the baseline: true quality is as likely to be lower as equal. For that reason, the team in one measured migration set its passing bar higher than the baseline mean. A cost search fixes that bar and writes down the reasoning ahead of round 1, choosing for instance the baseline's best repeat, and does not look up the mean afterward. This bar is the pre-registered quality floor.